**Q: I typed a task into `claude agents` without giving any path. Which folder does it run in?**

It runs in the directory you were in when you opened agent view. Agent view is Claude Code's screen for dispatching and watching background sessions, currently in research preview, and a new session uses its launch directory by default.

```bash
cd my-app
claude agents
```

A prompt typed here starts a session in `my-app`. Two things change the target from inside the view. Mentioning a listed repository with `@<repo>` runs the session there, and when the list is grouped by directory, the prompt goes to the selected row's directory.